`thinking` and `tool_choice` each have two values that Claude Fable 5.2 rejects with a 400 error in the Messages API:

- `thinking: {"type": "enabled"}` with `budget_tokens`
- `thinking: {"type": "disabled"}`
- `tool_choice: {"type": "any"}`
- `tool_choice: {"type": "tool", "name": "..."}`

The `thinking` pair fails because adaptive thinking is always on for this model. The `tool_choice` pair returns a 400 `invalid_request_error` because Claude Fable 5.2 doesn't support forced tool use.